A penetration tester at a consultancy works in her terminal all day with Claude Code, signed in with a permanent key she generated once. She reasons that rules against fixed keys are meant for servers and scripts, not for a person typing at a keyboard.

Anthropic's Cyber Verification Program does not make that distinction. On Anthropic's first-party API and Console, static or long-lived API keys are not permitted, and the ban explicitly includes interactive access to Claude Console, Claude for Enterprise, Claude Code, and other Anthropic application surfaces. Short-lived credentials issued and managed by the platform's native identity service are required instead. Timing depends on the access level her firm holds: under Red Team Access the rule applies with no Cutoff Date stated, while under Defense Access it applies by the Cutoff Date of December 15, 2026.